After one automated job ran far longer than anyone expected, and five more started alongside it, a site reliability engineer wants hard ceilings on what Claude can do in the company's repositories. The Claude Code GitHub Action can be capped in three ways, and capping the work per run lowers both GitHub Actions minutes and API token use.

First, limit iterations by setting `--max-turns` in `claude_args`, the input that passes CLI arguments to Claude Code:

```yaml
- uses: anthropics/claude-code-action@v1
  with:
    anthropic_api_key: ${{ secrets.ANTHROPIC_API_KEY }}
    claude_args: "--max-turns 5"
```

Here Claude gets at most five conversation turns. Second, set workflow-level timeouts so that a runaway job is stopped. Third, use GitHub's concurrency controls to limit how many runs go in parallel, which addresses the pile of simultaneous jobs.